Production spending on a Claude app will be lower, by the cache rate, than the figures recorded while probing models and effort levels on an eval. The gap arises because each model has its own prompt cache and because a different top-level effort shapes the Messages API's rendered prompt differently, so one probe may not benefit from another's cached prefix. Such walk readings are described as cache-cold. A developer handles them by warming every cell or by noting the condition beside each figure.